**Sessions work fine through our hand-rolled API wrapper, but we can't reach dreams. The wrapper attaches the Managed Agents beta header to everything. What did we miss?**

Check whether it sends `dreaming-2026-04-21`. Dream endpoints in Claude Managed Agents require that beta header, and `managed-agents-2026-04-01` alone does not grant access to them. That would explain the split you see: session calls use `managed-agents-2026-04-01`, so they succeed, while requests for dreams (the jobs that rebuild a memory store from past transcripts) lack the header they need. Update the wrapper so dream requests carry `dreaming-2026-04-21`, or use an SDK, which picks the header per call. Dreams are also in research preview, with access requested at claude.com/form/claude-managed-agents.